**Q:** We use profile containers, and some user profiles sit on network paths. Will a per-user OpenSSH client work with Claude Desktop on Windows?

**A:** It won't work where the profile folder is a UNC path, because Claude Desktop refuses such a folder for a per-user OpenSSH client. That is a client under the user's `AppData\Local`, named in `sshClientPath` with a path that starts with `%LOCALAPPDATA%\`, and supported for SSH remote sessions from Claude Desktop 4.4212.0. For profile containers, test one device first before you deliver the settings more widely. Per-user clients are meant only for devices with one user, not for devices that several users share. Where your packaging allows it, install the client under Program Files instead, because the user and the user's programs can replace a client under `AppData\Local`.